# Decision guide: telling Claude Desktop on 3P what a gateway model is

An LLM gateway in front of Claude Desktop on third-party (3P) may name its models differently from Anthropic. Several settings describe a model to the app, and each solves a different problem.

**Your gateway serves a Claude model under a routing alias.** Add the alias to `inferenceModels`, the app's explicit model list, and set `behavesAs` on that entry to the ID of the Claude model behind it, for example `claude-sonnet-5`. This needs Claude Desktop 4.29.0 or later. When the alias has no model version in it, users get the **Effort** control of the named model, and sessions assume its context window. An alias that contains a model version is handled separately, as an unrecognized model ID to be mapped to a Claude model.

**You want to decide which model answers a request for a tier.** Return `anthropic_family_tier`, with a value such as `sonnet` or `opus`, on the model object in the gateway's `/v1/models` response. A sub-agent asking for `sonnet` then runs on the marked model, whatever the user chose in the picker.

**Several models share one tier.** Put `is_family_default: true` on the one that should be used.

**The picker can't make a label out of the model ID.** Return `display_name`, which the app uses in that situation.

**Users need a hint about a model.** Return `description`, and one line appears below the label.

The four response fields are optional, and they work only when the app calls `/v1/models`. If every `inferenceModels` entry is a full model ID and the call is skipped, use entry fields such as `anthropicFamilyTier`.